Anthropic Sandbox Runtime (`srt`) has a key use case in sandboxing Model Context Protocol (MCP) servers to restrict their capabilities. In `.mcp.json`, the server's `"command"` becomes `"srt"`, and the original command, here `npx`, moves to the front of the arguments. For the filesystem MCP server the sandboxed entry reads:

```json
{
  "mcpServers": {
    "filesystem": {
      "command": "srt",
      "args": ["npx", "-y", "@modelcontextprotocol/server-filesystem"]
    }
  }
}
```